**When the environment puts no bounds on web tools**

Two kinds of Claude Managed Agents environment (beta header `managed-agents-2026-04-01`) leave an agent's searching and fetching unconstrained: self-hosted ones, and cloud ones whose networking is `unrestricted`. The reason is location, since these calls run on Anthropic's servers and not in the sandbox. The exception is a cloud environment set to `limited` networking, which extends its `allowed_hosts` to the web tools. For tighter control over the reachable sites, give `web_search` or `web_fetch` its own `allowed_domains` or `blocked_domains` list.